A data scientist at a retail chain ran the example notebooks without configuring anything beyond her API key. Now she is writing a standalone Python service and wonders what setup the notebooks were doing for her.

The notebooks of the Claude Skills Cookbook, in Anthropic's anthropics/claude-cookbooks repository, set the beta headers automatically. The cookbook says that Skills, the packages of instructions, code and resources that give Claude specialized capabilities, require these headers, and it shows the underlying pattern. The three values go into `default_headers` as one comma-separated string under `anthropic-beta`:

```python
from anthropic import Anthropic

client = Anthropic(
    api_key="your-api-key",
    default_headers={
        "anthropic-beta": "code-execution-2025-08-25,files-api-2025-04-14,skills-2025-10-02"
    }
)
```

The first value enables code execution for Skills, the second is required for downloading generated files, and the third enables the Skills feature. She builds her service's client the same way.